**Renaming and tagging a vault from the shell**

Suppose a Managed Agents vault, the beta object that holds credentials for agent sessions, should be named "Example vault" and carry the metadata key `environment` with the value `production`. One curl command to the Claude API does both, given the vault's ID in `$VAULT_ID` and an API key in `$ANTHROPIC_API_KEY`:

```bash
curl https://api.anthropic.com/v1/vaults/$VAULT_ID -H 'Content-Type: application/json' -H 'anthropic-version: 2026-10-21' -H 'anthropic-beta: managed-agents-2026-04-01' -H "Authorization: Bearer $ANTHROPIC_API_KEY" -d '{"display_name": "Example vault", "metadata": {"environment": "production"}}'
```

The route that this command calls is Update a Vault, `POST /v1/vaults/{vault_id}`.